**I heard Claude can reason through a problem before answering. Where's the on/off switch for that in the app?**

That feature is called thinking, and the location of its switch in the Claude app depends on the model.

For models with effort levels, click the model name next to the send button, mouse over "Effort," and switch the "Thinking" toggle on or off. The toggle may be labeled "Extended" instead. It doesn't appear at all for models where thinking is always on, such as Claude Opus 5.5 or Claude Fable 5.2; on those, choosing a lower effort level makes Claude think less.

For other models, click the model name next to the send button and switch the "Extended" toggle on or off.